Enterprise Frontier Safeguards (EFS) keeps retained Claude prompts and responses in storage that the customer controls. On Amazon Bedrock, a platform (a company serving Claude to its own end customers) may have end customers who don't use it. For those customers the data follows another path: if their requests are retained, Amazon stores them and Amazon reviews them.